The Cube MCP server, available through the Cube Software listing in the Claude marketplace, lets Claude explore a customer's financial model in Cube. That exploration covers companies, the chart of accounts, and the model's dimensions. The listing names Department, Entity, Product, Time and Scenario as examples of dimensions, and presents this capability under the heading "Understand what is happening."